**Decision guide: what goes into an `oncall-handoff` report, and in what form**

The `oncall-handoff` skill in the claude-tag-oncall plugin (anthropics/claude-tag-plugins) writes rotation handoffs from a report template. The questions below settle common drafting choices under that template, which yields to a team's own template where one is defined.

**Which guidance governs the wording?** The skill's "How to write it — simple, for a reader with no context" guidance applies to every section of the report. The writing rules in the template are additional format checks layered over it.

**Does a sentence open with a metric?** Reorder it, because users come before metrics. Gloss any metric that remains, expand any acronym, and keep the sentence plain and short.

**Would a chart or diagram help?** It is posted as a separate message with a caption. When an incident's explanation involves more than two systems, the template asks for a simple mechanism flow diagram of boxes and arrows, sent this way with a one-line caption.

**Is the detail inside a restricted incident channel?** Give the link to the channel instead of quoting what was said there.

**Is this the weekly digest, the one-screen variant for a broad audience?** Then neither customers nor individuals are named in it.

**Is a wry remark tempting?** The limit is one dry aside, and the condition is that the numbers have already earned it. Step 4 of the skill holds the complete rule. The TL;DR summary is off limits for jokes.